Turning a docx file into a pdf, or a csv file into an xlsx, is the job of the ONLYOFFICE Docs Conversion API (v8.2.0+), which accepts a synchronous or an async POST. For guidance on calling it, the Claude marketplace plugin ONLYOFFICE Developer Tools ships an agent skill under the name `web-converter`.